**Q: What does a full command channel setup look like on Web with the Zoom Video SDK, from import to listening?**

The working example in the Zoom plugin of Anthropic's knowledge-work-plugins repository runs in a fixed order. It imports `ZoomVideo` from `@zoom/videosdk`, creates a client, initializes it, joins the session, obtains the command client, and only then registers listeners for `command-channel-status` and `command-channel-message`. Condensed, it looks like this:

```javascript
import ZoomVideo from '@zoom/videosdk';

const client = ZoomVideo.createClient();

async function joinAndSetupCommandChannel(topic, jwt, userName) {
    await client.init('en-US', 'Global', { patchJsMedia: true });
    await client.join(topic, jwt, userName);
    const cmdClient = client.getCommandClient();
    client.on('command-channel-status', (status) => { /* ... */ });
    client.on('command-channel-message', (payload) => { /* ... */ });
    return cmdClient;
}
```

The `getCommandClient()` step must follow the join.